**Matching Claude to a one-step-at-a-time loop**

Run an action, send the result, wait for the next instruction: a computer use loop built this way has no room for a turn that holds three or four `tool_use` blocks. The Claude API can fit itself to that design by capping every turn at a maximum of one member tool call from the `computer_toolset_20260801` toolset. To ask for the cap, put `disable_parallel_tool_use` in the request's `tool_choice` and give it the value `true`.